**Q: Can a teammate who opens our Claude for Manufacturing setup file see the labor rate?**

No. The setup file holds the same `### Commercial rates` lines as the rates file, but with each value removed, so it shows only each rate's state:

```markdown
### Commercial rates

- **Labor rate:** confirmed - on the rates page - given by Pat Doyle, 2026-10-02
- **Burden rate:** set in environment (MFG_BURDEN_RATE)
```

Under the config profile's storage rule, the values live in an `MFG_*` environment variable or in the `## Plant rates` file and its private page. They never go in a file in a repo, a file copied between customers, or the setup file a teammate may be shown. Onboarding step 10 says where they go before asking.